Nkechi pushed an empty commit to nudge Claude into looking at her pull request again. The check came back titled **Code review not repeated — earlier findings still open**.

Code Review, Claude's managed service for GitHub pull requests, gives its **Claude Code Review** check run this title when it has kept an earlier review's result. To start a new review, Nkechi can push a fix for an open Important finding (🔴, a bug that should be fixed before merging), or resolve that finding's thread and push again.

Resolving can fall short where Claude Approvals is involved. If Claude Approvals reopens the thread, the same title stays after her next push. She then has two options: push a fix, or ask someone whose resolve counts to resolve the thread and push again afterward.